**Q: New to this. Can I kick off a Remote Control session on my computer from my phone without picking a folder first?**

Yes, if you turn on a setting first. Claude Desktop v18.35363.2 (2026-12-04) added a Code setting called "Sessions with no folder". It lets your phone or claude.ai start a Remote Control session on your computer without choosing a folder.

The setting is off by default, so it does nothing until you enable it. It also isn't available in two situations: in third-party deployments, where Claude Desktop is deployed with a third-party provider, and where a HIPAA restriction applies. If you can't find "Sessions with no folder", confirm your app version and ask whether either of those cases covers your installation.